# Troubleshooting: Claude Code plugin cost figures that look wrong or missing

The shell command `claude plugin details <plugin-name>` reports on a loaded Claude Code plugin. It prints the name, version, description and source, an inventory of skills, agents, hooks, MCP servers and LSP servers, the permissions, the projected always-on token cost (what the plugin adds to every session where it is enabled) and a rounded per-component table.

**The skill count is higher than the number of skills I wrote.** Commands are counted with skills. A plugin with two skills and one command shows `Skills (3)`, with the command's name in that list.

**My hook has no row in the per-component table.** Hooks get no estimate and no row. The inventory states the reason:

```text
Hooks (1)  PostToolUse  (harness-only — no model context cost)
```

**My MCP server has no token estimate.** MCP servers are also left out of the estimate and the table:

```text
MCP servers (1)  formatter-tools  (tool schemas resolved at runtime; not counted)
```

The missing number does not tell you what the tools add. Open a Claude Code session with the plugin enabled, run `/context`, and look at the `MCP tools` category.

**The numbers don't match what I observe.** The report's token counts are estimates, the table values are rounded, and actual usage may differ.

**`/plugin` shows no Context cost for my plugin.** The **Context cost** section, with its `Every turn:` and `When invoked:` lines, belongs to plugins in the official marketplace. It appears in the details pane when a user browses the marketplace's plugin list in `/plugin` and selects a plugin. A plugin in your own marketplace has no such section.